# To a new teammate: where the waiting happens in our Claude agent

You asked why our logs show minutes of silence with no request in flight. We use async tools on the Claude Messages API: slow tools get an immediate `tool_result` with `status: "running"`, and the real output follows later. When Claude has nothing to do until then, it calls the wait tool.

Nothing about that call is special on the wire. The response has `stop_reason` `tool_use` and a block like this:

```json
{ "type": "tool_use", "id": "toolu_02", "name": "wait", "input": { "timeout_seconds": 120 } }
```

Claude may leave `timeout_seconds` out. When it's there, it is Claude's limit for that one wait, and the API doesn't act on it. Applying it falls to our code.

The silence that you noticed is a hold: we simply don't answer the call yet. Claude's response came back before the hold began, so nothing is left open.

One case trips people up. We never hold when the response also calls another tool, because one message answers all of a response's calls and the other tool's first result would be delayed. A server tool call or an MCP connector call with no result counts, even though it doesn't look like one of our tools. We also skip the hold when no call is running.

When a job reports during a hold, we answer `wait` with `A result arrived.` and attach the late result. Anthropic recommends that wording for running and final late results alike; the API doesn't check it.

Two cautions before you tune anything. A time limit covers a single wait, and Claude can call `wait` again, so abandoning a job that never finishes means ending its call early. And a wait that outlasts the prompt cache's lifetime loses the cache.